Margit spent two years refining her valuation spreadsheet and must defend every number to her investment committee. She would like help digesting an earnings report, but she wants to see each proposed change before a single cell moves.

The post-earnings workflow in Claude Cowork divides the work that way. Claude handles the data pull, fetching the release and call transcript through the S&P Global connector, and cross-references them with the model in her attached folder. Margit makes the call on what moves. To review first, she ends her Cowork prompt with this line:

```
Show me the flags before I touch anything.
```

Flags are the items Claude raises, such as a forecast miss or an assumption that the transcript doesn't back up. She reads them, decides which deserve a change, and only then edits cells in Claude for Excel.